# Release checklist for a live agent transcript view

Work through these items before shipping an interface that renders event deltas from Claude Managed Agents. The feature is in beta (header `managed-agents-2026-04-01`) on the Claude API, Amazon Bedrock, Claude Platform on AWS, and Claude Models on Google Cloud (Anthropic managed). Event deltas are text fragments shown ahead of the buffered `agent.message`, which remains the record.

- [ ] **Each subagent shown live has its own connection.** The session-level stream previews the primary thread and nothing else. A child thread's text appears incrementally only on that thread's stream, opened with `event_deltas[]`.
- [ ] **No accumulator is shared.** The accumulate-and-reconcile code is reusable as it stands on thread streams, but each connection gets a separate instance.
- [ ] **The ID map exists where the SDK does not supply one.** In Python, TypeScript and PHP, the application stores previews by event `id` and merges every delta into the right entry. Python code can annotate it as `dict[str, BetaManagedAgentsAgentMessageEvent]`.
- [ ] **Orphaned previews are closed.** After an error or an interruption, the buffered message might never come, while `span.model_request_end` still does. Anything left in the map at that point will get no more deltas. In Python:

```python
for event in stream:
    match event.type:
        case "span.model_request_end":
            for event_id in previews:
                print(f"closing preview for {event_id}")
            previews.clear()
```

- [ ] **Partial text is never saved as final.** The server might shed deltas under load, leaving a contiguous prefix of the reply.
- [ ] **Tool activity does not depend on previews.** Tool use, tool results and MCP results are never previewed.